To speed up builds, a developer on GKE mounts a cache directory from the node into the agent sandbox template and adds a small init container to prepare it. She wants to know what will pass validation.

With the GKE add-on, `cma-dispatcher` runs CMA sessions on the direct path (`-claim-mode direct`), whose preflight inspects the template. No volume may use a hostPath, so her node mount fails. Allowed volumes are emptyDir, configMap, secret and persistentVolumeClaim, plus projected volumes with a configMap or secret source. None may project a service-account token, ClusterTrustBundle or PodCertificate.

Her init container needs a cpu limit and a memory limit, as every container does. The template must also have `fetch` and `worker` containers, leave `shareProcessNamespace` unset or false, and set `automountServiceAccountToken: false`.